**Counting only the lead agent's input and steps**

Dele runs a code-migration agent that hands pieces of work to helper agents. He wants two numbers for the lead agent alone: how many input tokens it consumed and how many request/response cycles it took.

The TypeScript Claude Agent SDK supplies both from assistant messages. Checking `!message.parent_tool_use_id` skips messages from subagents, which leaves the main loop. A set of seen IDs prevents double counting, because parallel tool calls produce messages sharing one ID.

```typescript
import { query } from "@anthropic-ai/claude-agent-sdk";

const seenIds = new Set<string>();
let totalInputTokens = 0;

for await (const message of query({ prompt: "Summarize this project" })) {
  if (message.type === "assistant" && !message.parent_tool_use_id) {
    const msgId = message.message.id;
    if (!seenIds.has(msgId)) {
      seenIds.add(msgId);
      totalInputTokens += message.message.usage.input_tokens;
    }
  }
}
console.log(`Steps: ${seenIds.size}`);
console.log(`Input tokens: ${totalInputTokens}`);
```

`seenIds.size` is the step count. Dele shouldn't extend the pattern to per-step `output_tokens`, which is a placeholder; output tokens are read from result messages.